**Standard Webhooks signing in Inference hooks**

Standard Webhooks is the specification that Anthropic follows when signing Inference hooks requests, the `POST` calls it sends to a Claude Enterprise organization's AI security server for allow or deny verdicts. Signing uses three headers: `webhook-id`, `webhook-timestamp` and `webhook-signature`. Anthropic sends the names in lowercase, but proxies are free to re-case them, so lookups should be case-insensitive. In Python, where `headers` is a dict of the request headers:

```python
lowercased = {name.lower(): value for name, value in headers.items()}
message_id = lowercased["webhook-id"]
timestamp = lowercased["webhook-timestamp"]
signatures = lowercased["webhook-signature"]
```